**Before I turn on fallback for refused requests: is there a surcharge or a special rate card I should know about?**

Neither exists. On Claude Platform, refusals and fallback (retrying a declined request on another model) have no charge of their own. You pay ordinary model prices in up to two places. A billed refusal costs what any other request costs on the model that ran it. The retry is a separate charge at the prices of the model it is sent to. For example, if Claude Opus 5.5 declines and Claude Opus 4.8 answers, a billed refusal's input runs at Claude Opus 5.5's $4 per million tokens, and the retry's input runs at Claude Opus 4.8's $5 per million. The rule applies on every platform.